A project on Java 8 can use Anthropic's base Java SDK, but converting Model Context Protocol (MCP) types to Claude API types with the client-side MCP helpers takes Java 17 or later. The higher minimum belongs to the artifact that carries the helpers, `anthropic-java-mcp`, which goes next to `anthropic-java`. In Maven, with each at 3.27.0:

```xml
<dependency>
    <groupId>com.anthropic</groupId>
    <artifactId>anthropic-java</artifactId>
    <version>3.27.0</version>
</dependency>
<dependency>
    <groupId>com.anthropic</groupId>
    <artifactId>anthropic-java-mcp</artifactId>
    <version>3.27.0</version>
</dependency>
```